The same custom tool can be answered in the ordinary way on one call and deferred on the next. On the Messages API with Claude Opus 4.8 and newer models, the application makes that decision in the `user` message immediately after Claude's `tool_use` block. An outcome sent there ends the call, while a `tool_result` marked `status: "running"` postpones the outcome. The block in that position is the call's first result, and a call whose first result is marked this way is termed an async call. Calls to server tools or MCP connector tools can't be async.

```json
{ "type": "tool_result", "tool_use_id": "toolu_04", "content": "Job accepted.", "status": "running" }
```